`incident-postmortem` is a skill in Anthropic's claude-tag-oncall plugin that runs in the incident channel after mitigation. It gathers the channel, the alert thread and the live data, then writes a one-screen zero-context postmortem, meaning one written for a reader who has never seen the service or the incident. The write-up covers what happened, impact with numbers, detection, a timeline with durations, why, the fix, follow-ups with owners and one before/during/after chart. A person edits and publishes it. If the oncall memory holds a team template, the skill follows it.